Hallucinated APIs and outdated patterns can be reduced, the Claude Code Setup plugin's claude-automation-recommender skill says, when Claude fetches live documentation instead of relying on training data. The skill raises this for codebases using Stripe, Twilio or SendGrid as third-party APIs; Prisma or Drizzle as ORMs; Express, FastAPI or Django on the backend; React, Vue or Angular on the frontend; AWS SDK or Google Cloud as cloud SDKs; or LangChain or OpenAI SDK as AI/ML libraries. For all of these, the Model Context Protocol (MCP) server it recommends is context7.